**One session per container for self-hosted Claude Code runners**

To stop Claude Code cloud sessions from sharing a container in a self-hosted environment, start every runner process in a new container or VM and destroy it once the process exits. That alone isn't sufficient: several sessions belonging to the same locked owner can still land in one container if capacity is above one or the drain grace is positive. The settings that prevent this are `--capacity 1` and `--drain-grace-sec` left at its default of `0`. Self-hosted environments are a public beta for Team and Enterprise plans.